**Q: We have a lot of federation rules, but my call to the Claude API only brings back 20. I was going to ask for 500 in one request. Will that work?**

No, 500 is above the allowed range. On `GET /v1/organizations/federation_rules`, the optional `limit` query parameter sets how many results come back per page. It defaults to 20, which explains what you're seeing, and it accepts values from 1 up to 100.

The largest page you can request is therefore `limit=100`. To read beyond that, take the `next_page` cursor from each response and send it as the `page` query parameter on the following request, stopping when `next_page` is null.